Installing a Python library from PyPI or a JavaScript module from npm means contacting a package registry, and a Claude Managed Agents environment with deny-by-default (`limited`) networking does not allow that out of the box. One boolean, `false` unless the developer changes it, permits PyPI, npm and similar registries together. In the TypeScript SDK it is set at environment creation:

```ts
const env = await client.beta.environments.create({
  name: "my_env",
  config: {
    type: "cloud",
    networking: { type: "limited", allow_package_managers: true },
  },
});
```

That boolean is `allow_package_managers`.